Six tool names, arranged as three validate-and-show pairs, appear in one lease connector for Claude. The consent pair is `consent_validate` with `consent_show`. LOI, short for letter of intent, names the pair `loi_validate` with `loi_show`. The abstract pair is `lease_validate_abstract` with `lease_show_abstract`. All six are listed on the Claude marketplace page for CREparser Lease Abstraction.